Two engineers at a crossword publisher disagree about limiting their puzzle-building agent. One wants the agent to pace its own effort; the other wants a dollar ceiling that the platform itself applies. Claude Platform has a separate feature for each wish.

Pacing matches task budgets on the Messages API. A task budget is measured in tokens, is only advisory, and lets the model self-regulate inside a single agentic loop.

The ceiling matches session budgets in Claude Managed Agents (beta). A session budget is a hard cap in US dollars on one session, enforced by the platform and written in cents, as in this Python value for $1.25:

```python
budget={
    "type": "limit",
    "max_list_cost": {"amount": "125", "currency": "USD"},
}
```

The request in flight when that cap is crossed still completes, so the final cost can end a fraction above it.